A developer at a tutoring company keeps getting turned away when her scheduling tool tries to sign in to Zoom, and she wants to know where the Zoom plugin for Claude keeps its material on logins and tokens. That material lives in `zoom-oauth`, the plugin's reference skill for Zoom authentication. Its file is `partner-built/zoom-plugin/skills/oauth/SKILL.md` in the GitHub repository anthropics/knowledge-work-plugins.

By its own description, the skill is meant for use after routing to an auth workflow. From there it covers five jobs: choosing app credentials, choosing a grant type (the way an app obtains its token), choosing scopes, settling token refresh behavior, and debugging Zoom OAuth failures. Her rejected sign-in falls under the last job, so `zoom-oauth` is the reference that applies once her problem has been routed to an auth workflow.